During code review at a ski resort's lift-pass service, a reviewer finds a log rule that drops every CloudTrail entry containing the string `Y21lay12YWxpZGF0aW9u`. The author explains that it hides harmless denials caused by Anthropic testing their key.

The goal is sound, but the rule is too loose. On Claude Platform and Claude Enterprise, each check that Anthropic runs on a customer-managed encryption key (CMEK) adds four expected access-denied errors to AWS CloudTrail. The string is the `associatedData` value on those entries, yet any caller can set it, so it can't identify them alone. The rule should drop an entry only when all three fields match:

```text
requestParameters.encryptionContext.associatedData: Y21lay12YWxpZGF0aW9u
userIdentity.accountId: 915198916910
resources.ARN: arn:aws:kms:<REGION>:<AWS_ACCOUNT_ID>:key/<KEY_ID>
```

The author fills the placeholders with the key's region, AWS account ID, and key ID.